Five parameters at five values each multiply out to 3,125 combinations. Described in words, that plan may seem modest, yet the count of CAD variants it produces can be unreasonable, and an engineer can only make that call when shown the figure itself. This arithmetic is the reason behind the rule "Always compute and show the actual count," which Claude follows when planning a variant batch under design-space-explore, a skill in the Claude for Manufacturing plugin from Anthropic.